**Q: The migration for `limited` sandboxes keeps distinguishing "another organization's key" from ours. What test settles that?**

Compare two organization IDs. In Claude Managed Agents (beta), the session's organization is the one that runs the session, and its **Organization ID** appears under Organization settings in the Claude Console. To get the key owner's ID, make a Claude API call with the key from outside the sandbox and read the `anthropic-organization-id` response header. Differing values mean that another organization owns the key, unless that organization is on your list of trusted organizations.

This test is for keys other than Claude Code routine tokens. A token that your code sends to a `/v1/claude_code/routines/` URL must not be tested, since a valid request starts a run.